**Q: Do I have to generate a whole protocol with the clinical-trial-protocol-skill, or can I just get the background research?**

You can stop at the research. The clinical-trial-protocol-skill, published in Anthropic's anthropics/healthcare repository, starts from an intervention idea, which is either a device or a drug, and offers two modes. Research Only Mode runs Steps 0-1, which collect information about the intervention and research similar protocols. Full Protocol Mode runs Steps 0-5, so it covers those same two steps and then continues through writing the protocol sections and generating the final file. Both modes begin at Step 0.